# Describing subagents and MCP servers in the TypeScript Agent SDK

Three types in the TypeScript Agent SDK (`@anthropic-ai/claude-agent-sdk`) describe subagents and Model Context Protocol (MCP) servers. Each answers a different question.

**Which subagents are available?** `AgentInfo` describes one available subagent that can be invoked via the Agent tool.

```typescript
type AgentInfo = {
  name: string;
  description: string;
  model?: string;
};
```

`name` is the agent type identifier, for example `"Explore"` or `"general-purpose"`, and `description` says when to use the agent. `model` holds an alias, a model ID, or `'inherit'`, which means the parent's model. An `undefined` value is a separate case: Claude Code then picks the model in the subagent model order.

**What state is an MCP server in?** `McpServerStatus` always has a `name` and a `status`, which is `"connected"`, `"failed"`, `"needs-auth"`, `"pending"` or `"disabled"`. Its optional fields are `serverInfo` (a `name` and a `version`), `error`, `config`, `scope`, `source` and `tools`. Each entry in `tools` has a `name`, and it can also have a `description`, a `_meta` object and `annotations` with the booleans `readOnly`, `destructive` and `openWorld`.

**Which server is behind this tool?** `McpServerProvenance` identifies the server that serves an `mcp__*` tool and records where that server's definition came from.

```typescript
type McpServerProvenance = {
  name: string;
  source: string;
  built_in?: true;
};
```

Its `name` is the name the server is registered under, the same value that `mcpServerStatus()` reports, so an application can match a tool's server to that server's status. `McpServerProvenance` and the fields that carry it require Agent SDK v0.3.274 or later.